The date on which Claude Sonnet 4.5 is retired can depend on where a developer reaches the model. Anthropic's changelog entry of Nov 30, 2026 covers the Claude API and notes that dates elsewhere may not match, because two platforms decide their schedules themselves. Those platforms are Amazon Bedrock and Claude Models on Google Cloud (Google managed).